**You allowed a force push and it is still blocked**

Saying "you can force-push" names only the verb, which may not be enough to get the action through. Say which branch the force push is for, or more generally state the detail that makes the action risky, and the block can clear. If it still holds, it may be one that no conversational approval reaches under the classifier's precedence order, in which case you switch out of auto mode and respond to the permission prompt. That is how Claude Code's auto mode classifier, the model reviewing Claude's actions, handles approvals stated in conversation.